**Glossary: terms behind the Compliance API user preferences endpoint**

**User preferences endpoint.** The call `GET /v1/compliance/organizations/{org_uuid}/user_preferences`. It is in beta, only Claude Enterprise organizations can use it, and it returns the instructions saved for Claude by people who are members of `{org_uuid}` at the time of the request.

**`conversation_preferences`.** The response field that holds the text a member entered under **Instructions for Claude** in claude.ai.

**`cowork_global_instructions`.** The response field that holds the text a member entered under **Global instructions** in Cowork.

**Account-level setting.** A setting attached to a person's account and not to one organization. Both fields above are of this kind. Someone who belongs to three Claude Enterprise organizations has identical text returned under all three.

**Domain claim.** A process that gives people two choices: bring their personal account's data into an organization, or start fresh without that data.

**Withheld instructions.** Values that the endpoint does not return. The two fields are always withheld together, and any one of these events is enough:

- The member picked the fresh start in a domain claim.
- The member let a domain claim's response deadline pass.
- The member began moving personal account data into an organization before the cutoff date.

**Cutoff date.** September 1, 2026, measured in UTC. The start of the move is what gets compared with this date. An unfinished move counts, and so does a move that no domain claim prompted.

**Outside organization.** An organization that does not sit under your parent organization. A claim or a move involving such an organization causes withholding just as one inside your own tree does.